**What a shared MCP gateway may reuse across users**

A multi-tenant gateway in front of a Model Context Protocol server has to decide whether one user's cached result can answer another user's request. When the response is meant for anyone, the gateway, a proxy or any client MAY cache it and serve it to all users; that is `cacheScope: "public"`. When caching is reserved for the requesting user's own client, the gateway MUST NOT give a cached copy to someone else; that is `cacheScope: "private"`. SEP-2549 (created 2026-04-09, Final, preserved as a historical record) defines both values.